`ANTHROPIC_API_KEY`, `ANTHROPIC_AUTH_TOKEN` and `ant auth login` are the three names behind credential lookup in the Anthropic Java SDK. The first two are environment variables. The third is a command whose login creates a profile. Each is a place from which `AnthropicOkHttpClient.fromEnv()` can resolve the credentials that a Java client uses for the Claude API, so the call takes no argument.

```java
AnthropicClient client = AnthropicOkHttpClient.fromEnv();
```